**We run a self-hosted environment for our agents. Is there anything on the command line for working its queue and seeing how it's doing?**

Yes. The Anthropic CLI (`ant`) has commands that drive and monitor the work queue of self-hosted environments, spread over two beta resources:

- `ant beta:worker`, with the actions `poll` and `run`
- `ant beta:environments:work`, with the actions `stats` and `stop`

Written out, the four commands are `ant beta:worker poll`, `ant beta:worker run`, `ant beta:environments:work stats` and `ant beta:environments:work stop`. Since both resources carry the `beta:` prefix, `ant` adds the `anthropic-beta` header without your passing it. To see which flags each one takes, append `--help`:

```sh
ant beta:worker poll --help
```